**403 when fixing our Claude IP allowlist from home**

Same Admin API key works fine from the office. I'm an admin, so I figured having the key was enough. What's different?

**Answer:** Your address is different. While an organization's IP allowlist is enforced and holds at least one range, a request to the Claude API's beta Replace IP Allowlist endpoint (`POST /v1/organizations/ip_allowlist`) from an address outside the list returns `403`. If your home address isn't covered by a listed range, that explains the refusal. Send the request from an address inside the list, such as the office. If you add your home range from there, allow for the delay: changes normally apply within about 15 minutes and can take longer.